`UpdateSession`, an IAM action of Claude Platform on AWS, authorizes writes to the contents of a Claude Managed Agents session. Sending events, changing resources and archiving a thread all map to it:

```text
POST   /v1/sessions/{id}/events
POST   /v1/sessions/{id}/resources
POST   /v1/sessions/{id}/resources/{id}
DELETE /v1/sessions/{id}/resources/{id}
POST   /v1/sessions/{id}/threads/{id}/archive
```

Each of these five routes has the CloudTrail event type Data.